During code review at a veterinary scheduling startup, a teammate flags a line that reads `new Anthropic()` and asks where the API key went. Another file in the same project passes the key explicitly, and the reviewer suspects that the shorter version is a bug.

Both versions are valid in the Anthropic TypeScript SDK. The explicit form hands the key to the client through the `apiKey` option:

```typescript
const client = new Anthropic({
  apiKey: process.env["ANTHROPIC_API_KEY"]
});
```

Reading the key from the `ANTHROPIC_API_KEY` environment variable is already the default, so the option can be omitted:

```typescript
const client = new Anthropic();
```

The two clients use the same credential. For the short form, the team only has to set `ANTHROPIC_API_KEY`, under that exact name, in the environment where the scheduling service runs.